**Q: Quick check on `max_tool_calls` in commerce-evals cases: the `present_suggestions` call doesn't count toward it, correct?**

Correct. The commerce-evals skill in the commerce-builder plugin (anthropics/commerce-agents) states that the turn's `present_suggestions` call is not counted. `max_tool_calls` is a key in a case's `expected` block, and its value is set from what a well-behaved agent needs. When you choose the number, keep in mind that a multi-item request fans out several searches in one round, so a well-behaved agent handling such a request makes several search calls.